On his first day at an insurance company, Gabriel opens Claude Code on the corporate laptop and gets `Unable to connect to API. Check your internet connection`. He wants a short list of suspects to bring to IT.

This error means the TCP connection to the API failed or never completed. Three causes are common: the machine has no internet access, a VPN blocks `api.anthropic.com`, or the company requires a proxy that hasn't been configured. Gabriel can check his connection, ask whether the VPN permits `api.anthropic.com`, and find out whether a proxy is mandatory, in which case he sets `HTTPS_PROXY` before launching Claude Code.

IT should also make sure the firewall allows the hosts in Claude Code's network access requirements. Brief interruptions need no action from him, because Claude Code retries intermittent failures automatically.